**We run Claude Code with telemetry off. It used to prompt before every read of a colleague's artifact, and now it doesn't. Did a setting get reset?**

No, Claude Code 2.1.295 (October 8, 2026) brought telemetry-disabled installs in line with other installs. The Artifact tool's permission prompts became the same five questions everyone else gets, replacing the prompt before each read of someone else's artifact and each data edit. A second change affects routines: scheduled runs and Run now runs in telemetry-disabled installs began publishing new private artifacts, and updating your own artifacts, without asking first, as they do in other installs.